Samir copied the spreadsheet analyst from the assistant-ui Managed Agents quickstart into his company's own project. Preparing the first commit, he notices a generated file, `claude-lock.json`, that the original anthropics/claude-quickstarts repository leaves out of version control, and he asks whether to do the same.

The file is written by `ant apply`, the command that creates the agent and its sandbox environment. It records their IDs, and the app reads it. The claude-quickstarts repository ignores `claude-lock.json` because every reader creates their own resources. That reason belongs to a shared example repository, and the quickstart's README gives the opposite advice for Samir's case: "In a project of your own, commit it." He should therefore add the file to his commit.